**Controlling a model switch with Claude Code hooks**

Blocking a change of model, confirming it, or attaching an annotation to it became possible through hooks in Claude Code 2.1.251 (August 28, 2026). The two events that arrived for this purpose were named `PreModelSwitch` and `PostModelSwitch`. For a hook that needs session staleness or the estimated re-cache cost when a session is resumed, the relevant event is a different one: from the same version, both values were passed to `SessionStart` resume hooks.